**Where does the environment ID go when deleting? New to this API.**

I'm a bit lost. When I call the Claude API to delete an environment, do I put the ID in a JSON body, a query string, or somewhere else? And what does one even look like?

**Answer:** It belongs in the URL path. The beta Delete Environment endpoint has exactly one path parameter, `environment_id`, a string that tells the API which environment to remove. An environment ID looks like `env_011CZkZ9X2dpNyB7HsEFoRfW`. Substitute it into the route `DELETE /v1/environments/{environment_id}`, which for that ID gives:

```
DELETE /v1/environments/env_011CZkZ9X2dpNyB7HsEFoRfW
```

In a shell script you can keep the value in a variable and build the address as `https://api.anthropic.com/v1/environments/$ENVIRONMENT_ID`.